Workflows built with Claude are far easier to evaluate and test than agents. A workflow is a predefined series of calls to Claude, so the developer knows each exact step, whereas an agent has Claude plan its own use of tools. Execution of a workflow is also more predictable and more reliable than execution of an agent.